An attacker who breaks into agent infrastructure has no cached credentials to take if agents keep no standing access. Anthropic's Zero Trust for AI Agents guide reaches that state by issuing permissions at the moment of need, limited to particular resources and a defined duration, and withdrawing them as soon as they have been used, with tokens lasting minutes and not hours or days. The approach is called just-in-time (JIT) access.